`manifest_error` is the field of a Claude Plugins API plugin marketplace validation report that is set when nothing could be validated. That happens when the repository or archive could not be read, or when `marketplace.json` is missing, malformed or over a limit. Otherwise it is null. Its companion `manifest_error_code` is a stable identifier for the error and is null whenever `manifest_error` is null. The Plugins API is for Claude Enterprise organizations only, and not those with HIPAA readiness enabled.